**A server key that anyone can look up**

Anyone can know your server API key if it was left at the published sample, which is why an upgrade of self-hosted Claude Managed Agents from 0.17.0 or earlier stops there: the newer release won't come up with that key. The fix belongs on the release you run today, with zero sessions active. Plan to update clients as well, because after the server restart the old value earns them a `401`. The value to look for is `<pick-a-strong-server-api-key>`.